Asking Claude for more than high effort from a Swift app runs into a ceiling, since the named reasoning levels in Apple's Foundation Models framework stop at high. The beta Claude for Foundation Models package gets past it, provided the model accepts the level. To cover all requests, set the level on the model, as the code does for `.opus5_5`. To raise a single request, name the Claude effort in a custom reasoning level: `.custom("xhigh")` or `.custom("max")`.

```swift
let model = ClaudeLanguageModel(
  name: .opus5_5,
  auth: .appAttest(clientID: "clid_..."),
  fixedEffort: .xhigh
)
```